Dropped requests and injected requests are two threats that remain for a Claude Enterprise MCP tunnel. A system between Anthropic and the organization's proxy can discard traffic. It can also send requests of its own to the proxy, even though Anthropic restricts tunnel access. The TLS session that encrypts this hop gives no proof that a request comes from Anthropic, so each MCP server must authenticate its callers.